**How Claude Code's `telemetry` mod checks its off-switches**

The `telemetry` mod in Claude Code reads the switches that turn analytics off before every batch it sends, using `$.env` for the environment and `$.settings` for settings. Because the check repeats per batch, a session that has since moved to a third-party provider or a gateway sends nothing more from then on. If the mod cannot read the switches at all, it sends nothing either.